An IT coordinator at a community college gets a request from a professor who wants to connect a hosting plugin to Claude. The professor assumes that appearing in the marketplace means Anthropic has vouched for how it works, and the coordinator needs to check whether that is true.

The Claude marketplace listing for the Nimbus Land plugin says otherwise. Its warning reads: "Only use plugins from developers you trust. Anthropic does not control which tools developers make available and cannot verify that they will work as intended or that they won't change." The trust decision therefore rests with the user. Before the professor connects Nimbus Land, the coordinator should decide whether the developer is one they trust, knowing that its tools may change later.